Claude Sonnet 4 had two announcements about its 1M token context window in August 2025. On August 12, Anthropic launched beta support for the window on the Claude API and Amazon Bedrock. On August 26, Anthropic increased the rate limits on that window for Claude Sonnet 4, and this increase was announced for the Claude API.